**I just want one number for the whole session, advisor and all. Do I need to loop over every thread and sum them up?**

A single call covers it. In Claude Managed Agents (beta header `managed-agents-2026-04-01`), the session object has a `usage` aggregate that already includes the tokens spent on advisor consultations, meaning the mid-turn calls to the stronger model in the roster. With the Python SDK:

```python
BETAS = ["managed-agents-2026-04-01"]
total = client.beta.sessions.retrieve(session.id, betas=BETAS).usage
print(total.input_tokens, total.output_tokens, total.list_cost.amount)
```

The object exposes `input_tokens`, `output_tokens` and `list_cost`. The cost amount is an integer string in minor units of USD, so divide it by 100 for dollars. Looping over advisor threads is useful only for breaking out the advisor's portion.